**Q: Our consolidated workbook has no inventory tab. Won't ncr-writeup just conclude we have none of the suspect parts in stock?**

No. The `ncr-writeup` skill in Claude for Manufacturing is told: "Never treat a missing tab as zero on hand." The consolidated dataset is the data the plugin joins from the plant's systems and exports, and its `inventory` tab normally supplies on-hand stock by location for the nonconformance report (NCR). When that dataset or the tab is missing, the skill either asks where the parts are, one location at a time, or reads the ERP or an inventory export. Each answer it gathers is recorded as unverified until it is confirmed.